`pending` and `rejected` are two values of `programs.efs.status` that a platform acts on for a marked end customer who gets zero data retention (ZDR).

| Status | Action |
| --- | --- |
| `pending` after it was `active` | Stop ZDR. |
| `rejected` | Stop ZDR, remove the mark, and treat the customer as one without Enterprise Frontier Safeguards (EFS). |

The mark is the platform's indication that the customer is eligible, and ZDR and EFS share it.